The `compaction` block, which holds the summary in Claude API on-demand compaction (beta `compact-2026-09-04`), appears only if the summarization call ends normally with text and without a tool call. Any other outcome still returns HTTP 200, with empty `content`, so read `stop_reason` first. The call is billed regardless and listed in `usage.iterations`, showing zero usage if no call could be made. Continuing without a summary and compacting later is always possible.

```python
if summary.stop_reason == "compaction":
    history = [{"role": "assistant", "content": summary.content}]
```